A Claude model ID, such as `claude-sonnet-4-6` or `claude-haiku-4-5-20251001`, identifies one pinned version of a model. When an API request names that ID, the underlying model stays constant for as long as the ID exists. The guarantee has a boundary: it covers model IDs only. The Claude API also accepts convenience aliases for some earlier models, which are shorter names such as `claude-haiku-4-5`, and those aliases fall outside the guarantee.